**My cleanup job strips old tags from claude.ai projects. If it removes one by mistake, I can always put it back?**

Not always. With Claude Enterprise project tags (Admin API beta), an archived tag key or an archived value can't be set on a project again, so removing such a tag is final. A tag key is the category, like `cost_code`, and the value is the code, like `CC-4410`. For a value on a tag key's list, the `archived_at` field tells you its state: `null` when it isn't archived, a timestamp when it is. Have the job treat archived keys and values with care before it sends `null` for them, since that request is the one that takes the tag off.